**Administrator Q&A: where telemetry labels for Claude Desktop sessions come from**

*A developer put `OTEL_SERVICE_NAME` in project settings. Why is it missing from local Code tab telemetry?*
Claude Desktop sets `OTEL_SERVICE_NAME` and `OTEL_RESOURCE_ATTRIBUTES` itself in local Code tab sessions. If no managed source sets either one, Claude Code ignores them in user, project or local settings files.

*Where should those labels go?*
Use the `env` block of a Claude Code MDM policy or managed settings file, for example `{"env": {"OTEL_RESOURCE_ATTRIBUTES": "department=engineering", "OTEL_SERVICE_NAME": "engineering-claude-code"}}`. Either variable or both may be set. Local sessions pick them up only if that policy or file has no `policyHelper` key and developers run Claude Desktop v4.20458.0 or later with a Claude account.

*How can telemetry show which remote machine a Desktop SSH session ran on?*
There are two ways: set `OTEL_RESOURCE_INCLUDE_HOST=1`, or name each machine in a custom attribute through `OTEL_RESOURCE_ATTRIBUTES`. The first places `host.name` in the resource block only, so the custom attribute is the choice when metric datapoints need the name.

*What does `OTEL_RESOURCE_INCLUDE_HOST` require?*
It is set on the remote machine, in the managed settings file the session reads, within the `env` block that enables telemetry. The session's copy of Claude Code has to be v2.1.326 or later. The attributes to expect are `host.name` and `host.id`.

*Can a configured `OTEL_RESOURCE_ATTRIBUTES` still be ignored?*
Yes. When the desktop app starts a session, a variable already in the launch environment can take precedence over settings files, and the debug log can name the ignored variable. A third-party Desktop deployment that names an OTLP endpoint in its provided environment also puts Desktop's own `OTEL_RESOURCE_ATTRIBUTES` there.